# On-call runbook: alert for oversized web fetch results

**Alert.** A Claude Messages API response contains this block from the web fetch tool. The HTTP status is 200, because fetch errors travel in the response body.

```json
{
  "type": "web_fetch_tool_result",
  "tool_use_id": "srvtoolu_01234567890abcdef",
  "content": {
    "type": "web_fetch_tool_result_error",
    "error_code": "content_too_large"
  }
}
```

**1. Identify the URL.** Take the `tool_use_id` and find the `server_tool_use` block named `web_fetch` with the same `id`. The address is in its `input.url`. A successful fetch would instead show a `web_fetch_result` with `url`, `retrieved_at` and a `document` block whose `source.data` holds the page text.

**2. If the target is a PDF.** The file would have pushed the request past the PDF page or size limits.

- Do not adjust `max_content_tokens`. It truncates text content only, and a PDF is binary content.
- Inspect the conversation history. Earlier PDFs and images count toward the same limits, and a retry without them can succeed.

**3. If the target is something else, such as a ZIP archive.** Content that is not text, HTML or PDF can trigger the same code when the API estimates that it will not fit in the context window that remains. Fetches made through dynamic filtering, where Claude filters content with code before it reaches context, are exempt from this check. Dynamic filtering needs `web_fetch_20260209` or later and a Claude 4.6 or later model or Claude Mythos Preview. It is unavailable on Microsoft Foundry deployments hosted on Azure.

**4. Record** the URL, the file type, the tool version and the number of attachments in the conversation.